**"I only wanted to extend it"**

A member picks the value that an attestation already has, hoping to push its end date back, and claude.ai shows a message about the comment. The date has not moved, and nothing else on the attestation has changed. Leaving the value untouched earns no exception, since the Security posture page applies its comment-related refusal equally to a same-value renewal and to the selection of a different value.